An account manager for a data-cleaning product relays three questions to the developer. One customer asks who on its side should apply to Anthropic for zero data retention (ZDR), another has no Anthropic organization, and a third says Anthropic approved it already.

On Claude Platform, the vendor creates an enrollment link for the user profile of each end customer (each of its customers) once that customer is ready to apply. The answers are these:

- Only an admin of the end customer's Anthropic organization can apply, so the link has to reach that person.
- An end customer with no organization creates one from the link.
- An end customer that Anthropic already approved links the user profile and doesn't apply again.

The developer creates each link against that customer's own user profile.